**Q: Why isn't "Premium" in the Tier dropdown for our Claude Enterprise members? I thought both options always showed up.**

They don't. On a legacy seat-based Claude Enterprise plan (Standard and Premium seats), the **Tier** dropdown in **Organization settings > Members** lists only the seat types your plan already owns. With zero Premium seats, the option is absent until one is purchased.

A plan that owns Premium seats but has assigned all of them behaves differently: reassigning another user to Premium brings up a prompt to buy an additional seat. Among the built-in roles, only Owners and Primary Owners can purchase seats. Members with a custom role whose Billing permission is set to "Can manage" can buy them too.